# Runbook: retire the setup token of a Claude Enterprise MCP tunnel

A setup token comes from an Owner and lets the tunnel stack's setup component add its certificate authority (CA) to the tunnel through the tunnel certificate API, which is in beta. Start this runbook as soon as setup passes. A running install has no need for the token, and whoever holds it can add or revoke a CA on the tunnel until it is revoked or expires.

**Engineer: delete the stored copy first.**

```bash
kubectl -n mcp-tunnel delete secret tunnel-setup
```

The token remains valid after this command. Don't remove `certificates.setupTokenSecret` from the install's values, since later upgrades and syncs succeed without the Secret.

Repeat the next three steps once per token.

1. **Owner: revoke the token.** The control is under **Setup tokens** on the tunnel's page in claude.ai.
2. **Engineer: print CA fingerprints.** Cover every install of the tunnel, counting stopped installs and those that share a cluster or host. On Helm, use each install's own name and cluster context. On Docker Compose, use its own deployment directory. An added host uses the CA of its first host.
3. **Owner: compare.** Match the fingerprints against **Certificates** on the tunnel's page. A CA that the token added survives the token's revocation. A forward proxy's CA isn't expected in the comparison.

**Escalation.** When nobody can account for a listed CA, follow the procedure for revoking an unused certificate with an Owner. It begins by ruling out an old CA that an install still serves. If the CA remains unexplained, also respond to the tunnel as compromised, even when the Owner has revoked that CA.